**How do I manage everything piling up in my workspace?**

*We've been building on Managed Agents for a while and resources keep accumulating. What operations are there for keeping on top of it?*

Managed Agents gives you five resource lifecycle verbs for managing what a workspace accumulates over time:

- list
- retrieve
- update
- archive
- delete

These are the management verbs you use to clean up after a flow has run, for example one that created a vault (a per-user credential container), attached a credential to it and ran an agent session. Archive and delete are separate verbs. Lifecycle management is one of the pieces to have in place before a Managed Agents app goes in front of real users.